Repeating and choosing are two abilities that a Claude Managed Agents workflow program (beta) has inside a phase, which is a named stage of a workflow run. The program, written by an agent to run many agents, can do a piece of work again, and it can select its next step based on what an agent returned. One use is having a draft revised until a review passes or a set number of rounds is used up.